# How to Set a Custom Retention Period for a Claude Enterprise Organization

This procedure sets how long Claude keeps an organization's chats and projects. The feature is available to Enterprise plan customers.

## Before you begin

Confirm your role. Only a Primary Owner or an Owner can set custom retention periods for the organization.

Choose a period of at least 30 days, which is the minimum. If you think in months, convert with the rule that every month counts as 30 days: three months means 90 days, regardless of which calendar months they span.

Consider what the change will remove. Modifying the retention settings takes effect on existing data at the moment you save, and anything that falls outside the new period is deleted immediately. That deletion is permanent, and the data cannot be recovered.

## Steps

1. Log in to your Owner Enterprise plan account.
2. Set the retention period you want, with 30 days as the minimum.
3. Save your changes.

Step 3 is the one that cannot be undone for older data. If you set a 90-day period for chats, treat conversations whose last message is older than 90 days as gone once you save, and check the number before you do.

## After saving

Claude tracks all retention-related actions and changes automatically in the organization's audit logs, which are records of activity in the organization. Open those logs to monitor changes to the retention settings and to follow data deletion events.